**Multiagent session: the two triggers (Claude Managed Agents, beta)**

A multiagent session, where a coordinator agent delegates to other agents, replaces one long single-threaded loop under either of two conditions:

- The work divides into independent pieces: several sources to research, many files or records to process, or any request shaped like "look into N things, then summarize".
- One piece requires so much reading that it would fill the agent's context.

Either condition is enough, so a task with few parts still qualifies when one of them is reading-heavy.